Four checks have to pass before a contributor to Anthropic's computer use quickstart asks the maintainers for review: all tests, linting with Ruff, type checking, and the pre-commit hooks. Ahead of that step come any needed documentation updates and tests for new functionality, and once review has been requested, the feedback is addressed. Together these form the five-step pull request process of the Computer Use Demo, written in `computer-use-demo/CONTRIBUTING.md` of `anthropics/claude-quickstarts`.